A cinema chain's showtime assistant went down on a Friday night because someone mistyped the Claude model name in a deployment file. The team now wants its release pipeline to catch that mistake before anything ships.

The Models API in the Claude API fits this check. When it became available without a beta header on December 17, 2024, three uses were given for it: querying the available models, validating model IDs, and resolving model aliases to their canonical model IDs. An alias is an alternative name that points to a canonical ID.

The pipeline can use all three. It validates the configured ID and stops the release if the check fails. It prints the available models so the engineer can spot the typo. If the file holds an alias, it records the canonical model ID in the release log.